The `claude-code-fixed` folder under `~/Library/Application Support/Claude-3p/` contains a copy of the agent helper, the signed binary that Claude Desktop on third-party (3P) launches on macOS for chats, tasks, and Code sessions. The copy has the same Team ID (`Q6L2SF6YDW`) and Signing ID (`com.anthropic.claude-code`) as the helper. An endpoint security rule that allows the helper by signing identity therefore covers the copy too. An administrator who allows the helper by path should allow the whole `claude-code-fixed` folder.